Couples who book venues through a wedding marketplace get a vow-writing helper built on the Claude API. The same company runs a nightly script that has Claude summarize its own sales figures. The lead developer wants to know which traffic Anthropic should be able to attribute to individual customers.

The feature for this on Claude Platform is the user profile, which lets Anthropic tell one customer's requests apart from the organization's own and from other customers'. User profiles are meant for anyone who offers Claude in a product or service to people outside their company, and gateways, routers, and resellers are included. The vow helper fits that description, since the couples are outsiders. The sales script is the organization's own usage and needs no user profile. If Anthropic hasn't said that the platform needs profiles, the developer should ask the account team.